**Q: What's a sensible first value for `budget_tokens`? I have short lookups and some gnarly multi-step analysis, both on Claude Haiku 4.5.**

Pick different starting points for the two workloads. With extended thinking, the deprecated Messages API mode where you set a token budget for reasoning, begin near 1,024 tokens for the short lookups. Begin at 16,000 or more for the complex analysis. Treat both as first guesses and move them according to the results you get. Raising the budget lets Claude Haiku 4.5 reason more, but the returns diminish and latency goes up. Keep `max_tokens` above whichever budget you choose.